**`onFailure` and `mcp_tool` hooks in Claude Code**

An `mcp_tool` hook in Claude Code calls a tool on an MCP server, and it supports `onFailure` from v2.1.328. The hook counts as failed when its server isn't connected or when the tool returns an error. With `"block"` set on an event such as `PreToolUse` or `UserPromptSubmit`, there is one more case: a non-empty answer from the tool is a failure too, unless the answer is `{}` or JSON that sets a hook output field other than `reason`.